**Q: A finding from an earlier run isn't in my new Claude Security results. I assume the Action just counts it as fixed?**

Absence is not enough. The Claude Security plugin's ci-review skill goes through `previous_findings` in its probe file. For each entry with no matching `claudeSecurityPluginFindingId` and `line` in the new `CLAUDE-SECURITY-RESULTS.jsonl`, Claude reads the code there with the Read tool. It then writes `CLAUDE-SECURITY-PREVIOUS.json` into the report directory, a JSON array with one object per entry read:

```
{"claudeSecurityPluginFindingId": "<id>", "line": <the entry's line>, "status": "fixed" | "not_reassessed", "note": "<one sentence>"}
```

The status is `fixed` only when Claude read the code and the flaw is gone. Otherwise it is `not_reassessed`, and the note says whether Claude cannot tell or the flaw is still there.